A developer building a slide-deck generator adds a stop button and logs every click. A tester presses it on a run that had already paused on its spending limit. The call succeeds, but the click never shows up in the run's event history, and the tester files a bug about a lost event.

The behavior is intended in Claude Managed Agents. The stop button sends a `user.interrupt` event. When a session is paused at its session budget, the spend cap set at creation, with all threads paused at the cap, that event is accepted and ignored. It does not appear in the event list, and it changes nothing about the session.

The client should not wait for the interrupt to be listed or retry it. When the session shows `stop_reason: budget_reached`, the useful actions are raising or removing the budget, either of which continues the work.